A fund controller receives long statements from a broker and from the fund's administrator. When a figure disagrees with the firm's own books, she has to find where in the document it appears before she can raise it.

Anthropic's guide "The AI Investment Firm" covers this under its use case for checking reports, notices and confirms against the firm's records. In that use case, Claude compares broker and administrator statements against the firm's internal numbers and cites each discrepancy by page.

For the controller, each difference would therefore come with the page on which it can be found. The guide treats statement checks as routine work for agents, in a middle office where the operations team directs the agents and works through the breaks, or reconciliation mismatches, that need judgment.